# Questions from a team automating Claude Code

**Several Claude Code instances work on one project. Can they track work together?**

Yes. Give each instance the same value for the environment variable `CLAUDE_CODE_TASK_LIST_ID`, and they coordinate on one shared task list. This applies in sessions that have the Task tools.

```bash
export CLAUDE_CODE_TASK_LIST_ID=release-prep
claude
```

**Our first `-p` query on a new machine ran without some of our claude.ai skills. Why?**

A non-interactive run started with `-p` and `CLAUDE_CODE_SYNC_SKILLS=1` downloads the skills enabled for your claude.ai account, which requires claude.ai authentication. On a machine that has not synced skills before, the run waits for the skill list, but only for the time in `CLAUDE_CODE_SYNC_SKILLS_WAIT_TIMEOUT_MS`. The default is 5000 milliseconds. Past that point, Claude Code sends the first query using whichever skills it has received. A larger value extends the wait:

```bash
export CLAUDE_CODE_SYNC_SKILLS=1
export CLAUDE_CODE_SYNC_SKILLS_WAIT_TIMEOUT_MS=20000
```

**Is that the same as `CLAUDE_CODE_SYNC_SKILLS_INSTALL_TIMEOUT_MS`?**

No. That variable (default 30000) limits the resync that runs mid-session when an app built on the Agent SDK reloads skills.

**Another group wants to run Claude Code through AWS. Which variable do they set?**

That depends on the service, because there are three. Claude Platform on AWS is selected with `CLAUDE_CODE_USE_ANTHROPIC_AWS`. Amazon Bedrock is selected with `CLAUDE_CODE_USE_BEDROCK`. Bedrock's Mantle endpoint has its own variable, `CLAUDE_CODE_USE_MANTLE`.